**Briefing: the Drata plugin in the Claude marketplace**

Drata appears as a plugin in the Claude marketplace at claude.com/marketplace/plugins/drata. The listing carries the tagline "Agentic Trust Management on demand." and offers an "Add to Claude" link, through which the plugin can be added to Claude.

*What the listing claims.* The plugin is built around Drata's MCP server. MCP stands for Model Context Protocol, and an MCP server exposes tools that Claude can call. According to the listing, this server allows automating all aspects of GRC (governance, risk and compliance) directly inside the Drata platform. The listing says the coverage spans the full lifecycle of eight things: controls, policies, risks, evidence, frameworks, vendors, personnel, and devices.

*What the tool list contains.* There are 24 tools on the listing. Every name starts with the prefix "Drata_" and continues with a verb: create, delete, get, list or lookup. These verbs describe the kinds of action the tools take on records in the Drata platform.

*List tools outside evidence and vendors.* Apart from the list tools devoted to evidence and to vendors, seven more list tools cover other parts of the platform:

- Drata_listDevices
- Drata_listPersonnel
- Drata_listPersonnelGroups
- Drata_listPolicies
- Drata_listRequirements
- Drata_listRiskRegisters
- Drata_listWorkspaces

Several of these names match areas in the listing's description. Devices, personnel and policies each have a list tool, and personnel has a second one for personnel groups. Requirements and workspaces are not among the eight areas in the description, but each has its own list tool.